Claude for Teachers for schools and districts, which Anthropic made available in the U.S. on August 28, 2026, lets school and district leaders bring educators and staff into one centrally managed organization. That organization operates under a single set of K-12 Terms. It comes with enterprise features like single sign-on, role-based access controls, and domain claiming.